**Beta status and header of Resumable Messages**

Resumable Messages, the Claude API feature that continues a paused response in a later request, is in beta. Requests that use it carry this beta header:

```
anthropic-beta: resumption-2026-10-08
```

As a beta feature, it is provided under the customer's agreement with Anthropic, such as the Commercial Terms of Service, and under the Beta Services section of the Service Specific Terms.